**Worked example: showing and hiding shared content in Zoom's Custom UI mode**

Suppose a developer is building a Windows app on Zoom Meeting SDK v6.7.2.26830 in Custom UI mode (`ENABLE_CUSTOMIZED_UI_FLAG`) and wants shared content to appear and disappear correctly. The Virtual Method Implementation Guide in the partner-built Zoom plugin (anthropics/knowledge-work-plugins) points to `ICustomizedShareRenderEvent`, which requires three methods.

She begins with the declaration:

```cpp
class ShareRenderEventListener : public ICustomizedShareRenderEvent {
public:
    void onSharingContentStartReceiving() override;
    void onSharingSourceNotification(unsigned int nShareSourceID) override;
    void onWindowMsgNotification(UINT uMsg, WPARAM wParam, LPARAM lParam) override;
};
```

The first method signals that the app has started receiving shared content. The second fires when a share source changes or sharing is closed. The third carries window messages from the share render's child HWND, its child window handle.

Display logic belongs in the second method, and it depends on the ID that arrives:

```cpp
void ShareRenderEventListener::onSharingSourceNotification(unsigned int nShareSourceID) {
    if (nShareSourceID == 0) {
        // Sharing stopped: call Hide()
    } else {
        // New ID: call SetShareSourceID(nShareSourceID) and Show()
    }
}
```

A new ID calls for two actions, `SetShareSourceID(nShareSourceID)` and `Show()`. An ID of 0 means that sharing has stopped, so the app calls `Hide()`.

If her build then fails with "No suitable user-defined conversion", the guide's diagnosis is that a method signature doesn't match the interface exactly. She would open the SDK header and copy the signature as written, comparing the return type, the parameter order, any `const` qualifiers, and whether each parameter is a pointer (`*`) or a reference (`&`).